Adjusting what gets logged for Claude Opus 5.6 should not cost a project its data sharing setting, which the model needs on Claude Models on Google Cloud (Google managed) unless the project is approved for zero data retention. Data sharing (Anthropic's access to prompts and responses) is separate from request-response logging, yet a `setPublisherModelConfig` request with no mask replaces the model's other settings. To change logging and keep sharing enabled, set `updateMask` to `loggingConfig`.